A role-playing game studio generates each region's full dialogue script, sometimes 200k tokens long, as one response in a batch job on Claude Opus 5.5. A developer is about to switch the job to Claude Opus 5.6 and expects the same length to carry over.

Those long responses come from a beta header on the Message Batches API:

```text
output-300k-2026-03-24
```

It allows up to 300k output tokens on Claude Opus 5.5, Opus 5, Sonnet 5.5, Sonnet 5, Haiku 5.5, Opus 4.8, Opus 4.7, Opus 4.6, and Sonnet 4.6. Claude Opus 5.6 is not among the models listed as supporting it, and its stated max output is 128K tokens, the synchronous Messages API limit. The studio can keep this batch job on a listed model such as Claude Opus 5.5, or split each script into shorter pieces for Claude Opus 5.6.